**Q: I'm a beginner, and my Zoom Meeting SDK web app is failing. I've already shared my platform, role, inputs and error. What evidence is left to gather?**

The sixth and last step of the Meeting SDK triage intake, in the partner-built Zoom plugin for Claude, covers a minimal reproduction and logs. Provide the minimal steps that reproduce the problem and the SDK logs, for which the intake points to `general/references/sdk-logs-troubleshooting.md`. Since your app is on the web, add three more items: your browser and OS, any console errors, and whether a corporate proxy or adblock is present. Those three apply to web issues specifically.